**`CLAUDE_CODE_PLUGIN_GIT_TIMEOUT_MS`**

`CLAUDE_CODE_PLUGIN_GIT_TIMEOUT_MS` is an environment variable that raises the time Claude Code allows for cloning a plugin marketplace, a catalog it installs plugins from. The default is 120 seconds, and the variable's value is in milliseconds. Use it for a large repository or a slow connection, and retry in the same shell where you set it.

Bash or Zsh:

```bash
export CLAUDE_CODE_PLUGIN_GIT_TIMEOUT_MS=300000
```

PowerShell:

```powershell
$env:CLAUDE_CODE_PLUGIN_GIT_TIMEOUT_MS = "300000"
```